**Q: Our team has Python services, some Go tooling and a Rust library. What do we install so Claude Code gets diagnostics in all three?**

A Claude Code code intelligence plugin connects to a language server for one language only, so you need three plugins, each with its own binary:

- **Python:** the plugin is `pyright-lsp`, and it needs `pyright-langserver`, which comes from the `pyright` package.
- **Go:** the plugin is `gopls-lsp`, and it needs `gopls`, which you install with `go install`.
- **Rust:** the plugin is `rust-analyzer-lsp`, and it needs `rust-analyzer`, which is a rustup component.

Install each binary before its plugin, and make sure it's on the `PATH` of the shell that starts `claude`. Diagnostics appear in terminal sessions, not cloud sessions.